Domain lists (`allowed_domains`, `blocked_domains`), usage caps (`max_uses`, `max_content_tokens`), `citations`, `url_sources`, `allowed_callers`, `cache_control`, `defer_loading` and `strict` can all be set, optionally, on the web fetch tool of the Claude Messages API. These fields do not force a choice among the three types `web_fetch_20260209`, `web_fetch_20260309` and `web_fetch_20260318`, because each type accepts all of them. Whichever type the `tools` entry carries, its name is `web_fetch`.

```json
{
  "type": "web_fetch_20260309",
  "name": "web_fetch",
  "allowed_domains": ["example.com"],
  "max_uses": 2
}
```